SEP-2577 (created 2026-04-14) stated that the deprecation period for Roots, Sampling and Logging in the Model Context Protocol (MCP) brought no backward compatibility issues. All three deprecated features were to continue working identically, and the proposal introduced no wire-level changes, meaning no changes to the messages exchanged between clients and servers. The assurance covered the deprecation period only; later specification versions that remove the features no longer give access to them.